**With `EnterWorktree` in the TypeScript Agent SDK, I figured `path` could point to any directory on disk. Are there rules?**

There are, and an arbitrary folder doesn't qualify. `path` tells `EnterWorktree` to switch into an existing git worktree, and what counts as a valid target depends on where the session currently is.

On first entry, the target has to be a registered worktree of the current repository. In a multi-repo workspace, a registered worktree of a repository nested inside the current one is also allowed.

Once Claude is already in a worktree session, a different condition applies: the target must sit under `.claude/worktrees/` of the session's repository. In either case, leave `name` out of the call, because `name` and `path` are mutually exclusive.